# Questions and answers: how far to trust upload signals in the Claude Compliance API

The `claude_file_uploaded` activity, returned by `GET /v1/compliance/activities`, has two fields that are easy to over-read: `purview_sensitivity_labels` (the Microsoft Purview sensitivity labels a file had at upload) and `inference_hooks_not_checked_reason`.

**Can a reported label prove how a file is classified?**
No. The values in `purview_sensitivity_labels` are taken from unsigned text inside the file. Treat them as a signal to alert on.

**Does a customer-managed key cover those label values?**
It does not. If the organization has a customer-managed key, the label values are not encrypted with it.

**Does type `found` mean a label was present?**
Not on its own. A rule looking for labeled files has to examine the entries of `labels` in addition to `type`.

**When is it correct to say a file had no label?**
Only when `type` is `found` and `labels` is empty. If `type` holds a value your code does not recognize, treat the answer as not known.

**What does `inference_hooks_not_checked_reason` report?**
It says why the file was stored without a verdict from the Inference hooks endpoint. The possible values are `"circuit_breaker_tripped"`, `"failed_open"` and `"unspecified"`.

**If that reason is absent, was the file checked?**
Possibly, but absence is not proof. A checked file has no reason, and neither does a file uploaded in shadow mode, a file that the Inference hooks rollout percentage left out, an upload to which no check applies, or a record created before the field existed.